Priya leads mobile development for a tutoring company, and she wants students to attend their video lessons inside the company's own Android app, with no jump to a separate one. The lessons already run on Zoom, so her question is how to put a Zoom meeting inside a native Android screen.

Anthropic's GitHub repository anthropics/knowledge-work-plugins holds a partner-built Zoom plugin for Claude, and one of its skills fits this job. It is named zoom-meeting-sdk-android and lives at `partner-built/zoom-plugin/skills/meeting-sdk/android/SKILL.md`. Its stated purpose is building Android apps with embedded Zoom meeting capabilities, using the Zoom Meeting SDK, Zoom's software development kit for embedding meetings, in native apps.

To use it, Priya installs the `partner-built/zoom-plugin` directory as a local Claude plugin. The plugin manifest is at `.claude-plugin/plugin.json`.